**Q: I've been running a little Docker box so Claude can do data work. Does the Claude API have something built in that covers the same jobs?**

It does: the code execution tool. It gives Claude a secure, sandboxed container in which it can run Bash and Python, issue system commands, write code, and create or edit files. Typical jobs are analyzing data, drawing visualizations, doing complex calculations and processing uploaded files, all within the API conversation.

In the Python SDK, the tool is one entry in the request:

```python
tools=[{"type": "code_execution_20250825", "name": "code_execution"}]
```

One condition to know before switching: the tool is not eligible for ZDR (zero data retention), and container data is retained for up to 30 days.